**Can we pause Claude Tag in Slack for a while without losing its memory and routines?**

Yes. Turning Claude Tag off deletes nothing. Claude stops responding wherever the setting is off, and switching it back on resumes with the existing memory, routines, and sessions.

An Owner or a Claude Tag admin can turn off a workspace's **Enable Claude Tag in this workspace** switch, a channel's **Enable Claude Tag in this channel** switch, or **Respond in all channels** (or **Respond in channels**) on the **Slack** page. An Owner can also turn off **Enable Claude Tag in Slack** for the organization, or turn off direct messages.

If your organization has set a retention period for Claude Tag sessions (Enterprise plan), it keeps running while Claude Tag is off and can delete inactive sessions.